`onMeetingStatus` is the Zoom Meeting SDK event for meeting status changes. According to the Pattern 3 example in the partner-built Zoom plugin from anthropics/knowledge-work-plugins, it uses four numeric status codes: 1 means connecting, 2 means connected, 3 means disconnected and 4 means reconnecting. The example subscribes to it through `ZoomMtg.inMeetingServiceListener()`.

```javascript
ZoomMtg.inMeetingServiceListener('onMeetingStatus', (data) => {
  console.log('📊 Meeting status:', data);
  // status: 1=connecting, 2=connected, 3=disconnected, 4=reconnecting
});
```